To shorten its quote form, a moving company's web developer plans to delete the "Where should we send your estimate?" field, since customers now log in with Claude accounts that supply an address.

The field is worth keeping. With signing in with Claude, a Beta Service, the ID token's `email` claim, present when the app requests the `email` scope, holds the address on the person's Claude account. That address can be an Apple relay address on either of two domains:

* `privaterelay.appleid.com`
* `private.icloud.com`

Messages that the moving company sends might not reach a relay address, so an estimate could go unseen. The app should ask the person for a contact address. When the domain of `email` is one of those two, the form asks the customer where to send the estimate.